An analyst who switches the sort order halfway through a paged usage report in the Claude Enterprise Analytics API gets a 400 error if the tool resends its saved position with the new `order_by` value. The same failure follows a new date range, a different `products[]` or `group_by[]` list, or an edited filter. The saved position is the pagination cursor, which on the cost and usage endpoints works only with the query that produced it. The fix is to drop the cursor and request page one with the new parameters.